**Look at the tunnel's page before starting a compromise response**

Three signs on an MCP tunnel's page in Claude Enterprise change the order of a compromise response: a missing **Connect tokens** section, a **Beta token**, or a **Beta** badge. With any of these present, the standard steps for shutting down and replacing the tunnel wait, and you first respond for a research preview tunnel. The one exception is when you have already been through those research preview steps and they directed you to the standard compromise response.